Before reordering the prompts in his document-review pipeline, a consultant named Idris wants evidence that putting shared reference text ahead of per-case text lowers the bill.

The Claude Cookbook guide "Cost Optimization on the Claude API", published August 9, 2026, tested this with prompt caching, which reuses an already-processed prefix across calls. It asked one question about three insurance claims. When a per-claim intake packet of about 1.1K tokens led the system block, each request wrote roughly 14K tokens to cache, and the three cost $0.2784. When the stable manual came first, with the `cache_control` breakpoint after it and the packet last, the total was $0.1273, or 54% cheaper. The manual's prefix of 12,965 tokens was written on the first claim and read on the second and third.

That was one recorded run, and costs vary between runs.